Someone who wants to find a course about Claude, or work through a tutorial without leaving the chat, can have Claude fetch Anthropic's own learning material. Claude searches the courses, tutorials, and use cases published on Claude Academy (academy.claude.com, Anthropic's free learning site), reads them in the conversation, and links every answer back to the site. Nobody has to sign in or create an account, and the access only reads content. The feature that provides this is the Claude Academy connector.